**We'd love to give Claude our complete API docs plus a big sample dataset through an Agent Skill, but I figure the whole bundle has to fit in the context window. True?**

No. The bundle lives on a filesystem, and files in an Agent Skill don't consume context until Claude accesses them. For that reason there is no practical limit on bundled content: a Skill can carry comprehensive API documentation, large datasets or extensive examples, and whatever goes unused in a task carries no context penalty.

The condition to keep in mind is "until accessed." Once Claude reads a reference file, its contents do load into the context window and cost tokens. Everything Claude leaves unread, however large, stays on disk at no token cost.